**Q: Is thinking limited to the latest Fable and Mythos releases, or do earlier ones like `claude-fable-5` and the Mythos preview have it too?**

The earlier ones have it too. Thinking is the Claude Platform feature that lets Claude reason through a problem before it answers, and seven Fable and Mythos models support it.

For Fable, those are `claude-fable-5-2`, `claude-fable-5-1`, and `claude-fable-5`. For Mythos, they are `claude-mythos-5-2`, `claude-mythos-5-1`, `claude-mythos-5`, and `claude-mythos-preview`. Both models you asked about are on the list, so you don't have to move to a 5.2 release to use thinking.